Kitchen staff at a restaurant group say they regularly worked 50-hour weeks at their ordinary hourly rate. The group's outside counsel needs to line up timesheets and pay stubs against the claim. The claim-chart skill's element templates in Anthropic's claude-for-legal repository list four baseline elements for an FLSA overtime claim.

There must be an employer-employee relationship covered by the FLSA, through either enterprise or individual coverage. The employee must have worked more than 40 hours in a workweek. The employer must have failed to pay time-and-a-half for the overtime hours. And the employee must be non-exempt, with the template noting that exemptions are affirmative defenses, which the party raising them generally must prove. Counsel maps timesheets to the second element and pay stubs to the third. As with every template in the file, the governing statute or pattern instruction controls and is confirmed before mapping.